An agent loop on the Claude API can report the passage of time by appending a count of whole seconds to the newest `user` message each time a request is about to go out. No request is skipped: even the opening one carries the count. After 252 seconds, the appended text reads `[elapsed 252s]`. Anthropic, which tested it with Claude Opus 5.5, calls this marker the clock, one of the two changes in its technique for showing the model elapsed time.